**My understanding is that the tool search cookbook sends only the search tool in the `tools` parameter, and nothing else. Right?**

That matches the recipe's explanation but not its code. The text of the Claude Cookbook recipe "Tool search with embeddings" (November 24, 2025) says that Claude starts with only `tool_search`, the meta-tool for finding other tools. The Python sample, however, passes the entire tool library together with the search tool on every request:

```python
response = claude_client.messages.create(
    model="claude-sonnet-5-5",
    max_tokens=1024,
    tools=TOOL_LIBRARY + [TOOL_SEARCH_DEFINITION],
    messages=messages,
    extra_headers={"anthropic-beta": "advanced-tool-use-2025-11-20"},
)
```

`TOOL_LIBRARY` is the full list of tool definitions, and `TOOL_SEARCH_DEFINITION` is the definition of `tool_search`. In the recipe's recorded weather example, the first turn calls `get_weather` directly, with no search before it. Keep this mismatch in mind when you copy the sample.